Claude runs on three cloud platforms: AWS, Google Cloud, and Azure. It can also be bought through AWS Marketplace. Anthropic gives these details when describing how firms deploy Claude for Financial Services, its offering for banks, insurers, asset and wealth managers, and fintech firms, and describes deployment across the three clouds as flexible.